A teardown script for an internal IT helpdesk agent stops on a 400 error while removing the registration of an Amazon S3 bucket that no workspace uses anymore. The developer assumes that nothing happened.

That assumption may be wrong. Under Enterprise Frontier Safeguards (EFS), in beta on Claude Platform, the registration is an External Storage, Anthropic's record of the bucket. When its status is `draining`, the first Admin API delete call returns a 400 error with `external_storage_in_use`. The error alone doesn't settle the outcome, so the script should get the External Storage and read `status.removal_started`:

- `false`: the error's message explains what to do, so the script should show that message to the developer.
- `true`: the removal has started and can't be undone. The script sends the delete again every few minutes until it succeeds.